Claude's Microsoft 365 connector is read-only for a work or school account unless an admin has enabled write tools, the tools that let Claude take actions such as sending email or updating a calendar. Searching and analyzing data is always available. When write tools are on, every action stays within the user's existing Microsoft 365 permissions. With or without them, Claude can't change Teams settings or permissions.